Code with Claude began in San Francisco. Anthropic's announcement of March 18, 2026 said that its developer conference had launched in that city the previous year. The same announcement said that the 2026 edition was to add two cities where the conference had not been held before, London and Tokyo.